**From repeated jobs to skills in Claude**

The work a person repeats most often is a good place to look for something to hand to Claude. A bench sheet needed before every experiment or an action list needed after every meeting both qualify. The job may be a single step, or it may be a few steps that naturally go together. Either size can be written up as a skill: instructions that Claude opens when a matching job appears. This guidance comes from AI Fluency for Scientists (beta) on Claude Academy.